Testing on real documents comes before running at scale in the sequence described by one Claude marketplace listing. Three kinds of reusable component go through that sequence: extractors, classifiers and workflows. Users build and test them, and the large-scale runs then take place in the user's own Extend workspace. This description belongs to the Extend plugin, which handles parsing, extraction, classification and splitting of documents.